# Design note: labels for a product-settings timeline

Our timeline displays entries from the Compliance API feed (`GET /v1/compliance/activities`) about how an organization's Claude products are configured. Raw activity type names do not always match the wording that administrators use, so this note fixes the labels.

**Model settings.** We label `org_model_low_agentic_mode_updated` as "efficient mode changed", because the type records an administrator turning efficient mode for unified Chat and Cowork on or off. `org_model_router_updated` does the same for the model router in unified Chat and Cowork, and `org_model_default_updated` records an administrator changing a default model setting. All three can concern either an organization or a role, so the labels must not say "organization-wide".

**Working across apps.** The "Let Claude work across apps" setting has one type for each direction: `org_work_across_apps_enabled` and `org_work_across_apps_disabled`. Updates to the OpenTelemetry monitoring export settings for Office agents arrive as `org_office_agents_otlp_settings_updated`.

**Organization library.** A member who submits one of their own skills or plugins for publication produces `org_library_submission_created`. We label `org_library_submission_resolved` neutrally, since it covers acceptance, denial and an accepted submission finishing publication. `org_library_submission_withdrawn` applies to a pending submission pulled back before any reviewer decided on it.

**HIPAA configuration for local modes.** The label for `org_hipaa_claude_code_cowork_restrictions_enabled` reads "applied to Claude Code (local mode) and Cowork (local mode)". The label for `org_hipaa_claude_code_cowork_restrictions_deferred` reads "left off at launch", because that configuration was not turned on for the organization when it launched and stays off until it is applied.